**`tool_result` blocks for parallel tool calls**

`tool_result` blocks return tool output to Claude in the Claude Messages API. When one assistant turn contains several `tool_use` blocks (separate requests to run tools), each needs its own matching `tool_result`, and all of them sit in the `content` list of one message with `"role": "user"`. In Python, `tool_calls` below is the list of `tool_use` blocks and `process_tool_call` is the client's function that runs a tool by name:

```python
MESSAGES.append({
    "role": "user",
    "content": [
        {
            "type": "tool_result",
            "tool_use_id": tool_call.id,
            "content": process_tool_call(tool_call.name, tool_call.input),
        }
        for tool_call in tool_calls
    ],
})
```